In the admin panel of a landscaping-quote assistant, one experimental Claude capability is greyed out for the newest models. A developer hard-coded that restriction back when those models were not supported, and now a colleague asks whether it still holds.

The capability is Dreams, a research preview on Claude Platform. On October 1, 2026, Dreams added support for three models:

- Claude Opus 5.5 (`claude-opus-5-5`)
- Claude Fable 5.1
- Claude Sonnet 5.5 (`claude-sonnet-5-5`)

The developer can add those three to the panel's allowlist for Dreams and enable the option when one of them is selected. The "experimental" label should stay, since Dreams was still a research preview when the support was announced. The update named only these three models, so it is no basis for unlocking other recent models in the panel.